# Decision guide: which Claude Code mod event controls the text Claude reads

Claude Code mods change what reaches Claude through hooks, JavaScript handlers registered with `on(eventName, handler)` that receive `$` (the mods API), `e` (the event) and `next` (the rest of the handler chain). The right event depends on which text you want to affect.

| Goal | Event | What to do |
| :- | :- | :- |
| Keep a prompt from being sent | `prompt.submit` | Return `{ drop: 'the reason' }` without calling `next` |
| Stop the `/command` of a skill with `context: fork` | `command.run` | Return `{ text: 'the reason' }` without calling `next` |
| Change a `/command`'s arguments | `command.run` | Return `next({ ...e, args: newArgs })` |
| Work on one section of the system prompt | `prompt.section` | Handle each section |
| Work on the context sent with the first message | `prompt.context` | Handle that context |
| Work on a skill's text | `skill.prompt` | Handle the skill's text |

**Dropping or blocking.** After a drop, the user's text returns to the prompt input along with the message `Prompt dropped by a hook:` and your reason. A forked skill needs the second row because `prompt.submit` never runs for its command.

**Arguments or prompt text.** Once `command.run` handles arguments, any `prompt.submit` hook that rewrites `text` should leave commands alone. It can recognize them because `e.command` is set, a field that needs Claude Code v2.1.299 or later.

**Treating skills by origin.** To handle skills differently depending on where they came from, read `e.pluginName` for the plugin and `e.path` for the file inside the `skill.prompt` hook. Both fields also need v2.1.299 or later.